A tool call in Claude Code 2.1.300 or later is denied when a hook hands over input that the tool rejects, and any unknown keys in that input are dropped. The release made hook-provided input go through the same validation as input that Claude produces itself. The change covers the `updatedInput` coming from two hook types, PreToolUse and PermissionRequest.